**Gating a risky call on the application's records**

Gating a risky tool call means that an application built on the Claude API refuses the call until its own records show a passed approval or check. It matters with async tools, whose results can arrive much later than their calls, because Claude keeps working and may request a deploy, refund or payment early. The records are filled from the approver or from the checking system itself. Anything that Claude sends is excluded as an input, and so is text that a tool passes on, such as an email body.